The recorded run of the Claude Cookbook RAG guide (July 2, 2024) showed targeted improvements lifting end-to-end accuracy from 71% to 81% compared with a basic Retrieval Augmented Generation pipeline. Average Mean Reciprocal Rank (MRR) rose from 0.74 to 0.87. Claude 3 Haiku handled generation in that run and Claude 3.5 Sonnet acted as the judge, so a re-run on current models should be expected to give different absolute values.